**Detecting that a managed agent has run out of work**

Code that reads an agent's live events needs a signal for leaving its loop. In Claude Managed Agents, a beta feature of Claude Platform, going idle is the last step in handling a user event, following the tool calls and streamed updates. Once no work remains, the agent announces this with an event whose type is `session.status_idle`. A check in the Python SDK, over a `stream` returned by `client.beta.sessions.events.stream(session.id)` for a running session, looks like this:

```python
for event in stream:
    if event.type == "session.status_idle":
        break
```